**Case review by: what to do for each reading**

**Case review by** is a line in a workspace's side panel on the Claude Console's **Workspaces** page. After you save a customer-owned bucket for Enterprise Frontier Safeguards (EFS, beta), a reading of **My organization** shows that the save worked. For any other reading, open the workspace on the **Data retention** page and click **Save** again, even with nothing changed. If you can't do that, or the reading still isn't **My organization**, contact your Anthropic account team before you send real traffic.